**I switched PR Steward from Off to Customize, and now it starts without being asked. Is that a bug?**

*All I wanted was the toggles.*

That's expected behavior. In the **PR Steward** settings under **Settings > Code** on claude.ai, **Customize** does two things. It lets you choose what PR Steward, the agent for the GitHub pull requests you open, works on. It also changes when PR Steward starts, because with **Customize** selected it follows each repository's own setting for starting.

So the limit you had under **Off**, where only your own label or comment could start it, is gone. The same happens when you move to **Customize** from **Only when tagged**: PR Steward can then start by itself.